**What switching effort late in a conversation cost**

Spending $0.20 USD on Claude Sonnet 5.5, $0.41 USD on Claude Opus 5.5, or $1.02 USD on Claude Fable 5.1 was the prompt-side price of one request that altered top-level effort with 101,000 tokens already in the prompt cache. Anthropic took these list-price numbers in October 2026 on the Messages API. In the same model order, another way of adjusting effort came to $0.010, $0.020, and $0.025 USD, since it read the full cache. That alternative is the per-message effort change.